A game studio hosts its bug-triage agents on Kubernetes with self-hosted Claude Managed Agents. After rolling the database back to a backup, the platform engineer wants the API answering again while no sandbox is running, so that restored records can be fixed first.

Deploying only the server chart achieves this. From the top directory of the old release's archive, meaning the release the backup came from, the engineer runs:

```bash
helm upgrade cma-server kubernetes/server/chart --namespace cma-server -f cma-server-values.yaml --wait
```

The sandbox chart is a separate deployment, so it can wait until the corrections are done.

Clusters with autoscaling are an exception. There, the usual `helm upgrade` doesn't start servers that were stopped, and the restore stops them before the databases are swapped. If the studio autoscales, the engineer follows the separate two-step procedure for autoscaled servers to start them.